A Claude Code hook that calls a script kept inside the project should find that script no matter which directory Claude is working in at the time. This matters for hooks checked into the repo through `.claude/settings.json` and shared with a team. The way to get that independence from the working directory is to reference the script with the `CLAUDE_PROJECT_DIR` environment variable in the hook's command.